**The `Scroll` keybinding context in Claude Code**

`Scroll` is the Claude Code keybinding context for conversation scrolling and text selection, and its actions are available when fullscreen rendering is enabled. `scroll:lineUp` and `scroll:lineDown` move one line and are bound to `wheelup` and `wheeldown`, so the mouse wheel triggers them. `scroll:top` (Ctrl+Home) jumps to the start of the conversation. `scroll:bottom` (Ctrl+End) jumps to the latest message and turns auto-follow back on.